**Jurisdiction in the `/legal-clinic:draft` skill**

The `/legal-clinic:draft` skill belongs to the legal-clinic plugin in Anthropic's claude-for-legal repository and produces first drafts of documents for law school clinics. Court formatting differs from place to place, so one step of its workflow applies the jurisdiction recorded in the clinic's configuration file, `~/.claude/plugins/config/claude-for-legal/legal-clinic/CLAUDE.md`.

That step has three parts. The first is the caption, the heading of a court document, which follows state and local court rules. The second is service requirements: who gets served, how, and by when under the court's rules. The third is local quirks, meaning page limits, font requirements and standing orders.

One principle runs through the step: apply what has been ingested and flag what has not. For captions, the skill tells Claude to use local rules if they were ingested at cold-start. If they were not, the state default is used and this flag is added:

```
[VERIFY CAPTION: local rules not loaded — confirm format against [Court]'s current rules]
```

Flags of this kind sit inline, in the text of the draft. The skill defines three general types. `[FACT NEEDED: ...]` marks a fact that the document requires and the case notes lack. `[VERIFY: ...]` marks a legal or factual assertion that must be checked before filing. `[UNCERTAIN: ...]` marks a point where the skill is genuinely unsure and says so instead of guessing.

The skill states that none of this replaces jurisdiction-specific research. It applies the local rules that were ingested, and it flags places where rules were not ingested or might have changed.